**The `tools` option with a list of built-ins**

`tools: ["Read", "Grep"]` is an availability setting in the Claude Agent SDK, meaning it determines which tools appear in Claude's context. With this value, `Read` and `Grep` are the only built-in tools in that context, and every unlisted built-in is removed. The option has no effect on MCP tools, so tools from servers passed in `mcpServers` remain.

```typescript
options: {
  tools: ["Read", "Grep"]
}
```